Daloopa's listing on the Claude marketplace makes a claim about reliability: it says the connector provides a "zero-hallucination foundation" for any quantitative financial analysis in Claude. Hallucination here refers to a language model producing information that is made up. The phrase is the listing's own claim about Daloopa, a connector that supplies financial fundamental data and KPIs with hyperlinks to the documents behind them.